For an invoice-reading tool, a developer wrote the opening characters of Claude's reply himself, so that the model would carry on from there. The trick worked on Claude Haiku 4.5. On Claude Haiku 5.5 each Messages API request returns a 400 error, and turning thinking off does not help.

The trick is called an assistant prefill: a final assistant turn in `messages` that the model continues. Claude Haiku 4.5 accepts a prefill when thinking is off. Claude Haiku 5.5 rejects it with a 400 error, even when thinking is disabled. The `messages` array has to end with a user turn:

```json
{
  "model": "claude-haiku-5-5",
  "max_tokens": 16000,
  "messages": [{ "role": "user", "content": "..." }]
}
```

His prefill existed to control the output format of the extracted invoice data, and for that purpose the replacement on Claude Haiku 5.5 is structured outputs.